**Which scan errors call for a rescan right away?**

*I'm writing retry rules for `errored` content scans in Claude's Plugins API and planned to re-upload on anything that looks transient.*

Split the two transient-looking values. With `reason` `scan_did_not_finish`, the scan did not finish or its result is no longer available, and the remedy is a new scan of the files.

With `scan_unavailable`, either the scan could not run or its result is unavailable at the moment. Check that before doing anything else, beginning with another read of the version after a few minutes. While results are unavailable, every scanned version in the response reads `scan_unavailable`, even one whose scan is `completed`. Requests sending the `ce-plugins-2026-09-01` beta see hyphens instead of underscores in these values.